After updating his MCP (Model Context Protocol) SDK, a developer building a desktop research assistant finds that sign-ins to one provider are rejected. His callback handler takes only `code` from the redirect URI and hands it on.

SEP-2468, the Final MCP proposal created 2026-03-25 on the `iss` parameter that names the issuing authorization server, anticipated this. When an authorization server's metadata contains `authorization_response_iss_parameter_supported: true` but the host's callback handling does not forward `iss` to the SDK, those flows are rejected. They stay rejected until the host is changed.

The fix is in his callback: extract `iss` from the redirect URI alongside `code`, and pass both to the SDK so it can compare `iss` with the expected issuer. Servers that don't advertise support aren't affected by this change. For binding requirements he should consult the current MCP specification, because the SEP preserves the design as accepted.